Launching background compaction (Claude API, beta `compact-2026-09-04`) calls for some advance planning. The conversation continues on its full, unsummarized history until the block is swapped in, so the request should start while the context window can still absorb the turns that come in meanwhile. Capacity on the API side matters too. The compaction call is counted against rate limits the same as any other request, and for its duration the application has two requests open simultaneously.